**What clearing a turn-scoped system message does to the prompt cache**

A turn-scoped system message (`role: "system"` with `clear_at: "next_user_message"`, a beta feature of the Claude Messages API) clears on the request that appends the next user message, meaning its text stops reaching the model. On that request, a `cache_control` breakpoint on the turn that the message followed still matches, and so does any earlier breakpoint. If the breakpoint sits on that turn, the reprocessing is limited to one assistant turn: the one between the cleared message and the new user message.